After the Claude Messages API has summarized a conversation, the server discards the earlier content on later requests by itself. The client's job is to add the full response to its message list, as this Python line does:

```python
messages.append({"role": "assistant", "content": response.content})
```

The marker that the API uses is the `compaction` block within `response.content`: all content blocks ahead of it are dropped, and the conversation resumes from its summary. This is how the beta threshold compaction feature carries a summary forward.